A platform administrator lists a Claude Code plugin that has no `plugin.json` of its own. She pointed the listing's `hooks` field at a file path, and now the **Errors** tab of `/plugin` shows `not yet supported in a marketplace entry`.

When a plugin lacks `.claude-plugin/plugin.json`, its marketplace entry (the plugin's listing in a marketplace) serves as the manifest. This is so whatever the entry's `strict` field says, so switching `strict` between `true` and `false` doesn't alter it.

The error comes from the form of the `hooks` value. In such an entry, `hooks` should be written as an inline object. A file path or an array there produces an error like the one she saw. She fixes it by replacing the path with the hook configuration itself, written as an object directly in the entry.